Brand, performance and information gain are three demands that great organic content has to balance: it should reflect a brand's voice, do well in search, and give readers genuine new information. Most models miss that balance, falling short on either creativity or instruction adherence, in the view of Alex Halliday. Halliday is the CEO of AirOps, a startup that helps marketing teams win visibility in AI search, and he called the relationship among the three a "healthy tension."